**Choosing a deduplication key for span data**

*We load Claude API OpenTelemetry spans into our own tables and aggregate them. Can I trust that each row is unique, or do I need a key?*

You need a key unless your observability platform removes duplicates for you. The same span can be delivered more than once, for example when a delivery is retried, and a repeated span would inflate a token sum. Use the trace ID together with the span ID, and count each such pair one time. Apply this step before adding up `gen_ai.usage.input_tokens` and `gen_ai.usage.output_tokens`. If your platform already discards duplicate spans, no extra handling is required.